**I've only used AI for autocomplete. Is it true that by 2025 teams were handing it whole chunks of implementation work, like tests and docs?**

Yes, according to Anthropic's 2026 Agentic Coding Trends Report. It says that in 2025 engineering teams discovered AI could handle entire implementation workflows, and it lists four kinds of work within them: writing tests, debugging failures, generating documentation, and navigating increasingly complex codebases. The same report adds a caveat from Anthropic's Societal Impacts research: developers reported being able to "fully delegate" only 0-20% of tasks, so handling these workflows still took place alongside human supervision and validation.